Brex's AI data engineering agent, built by the company's Data & Analytics team, lets any engineer complete tasks that previously required specialized knowledge. One example is adding data tables along with all the necessary file edits and test configurations. Sumeet Marwaha, Brex's Head of Data & Analytics, described the effect in Anthropic's October 30, 2025 article about Brex's use of Claude Code: "It's like a 4x speed increase across maybe 2x more people that are contributing."